A data analyst at an auto parts supplier is arranging nightly file drops and needs a list of what feeds the morning numbers. Besides the consolidated dataset from `data-consolidate`, the `daily-production-report` skill in the Claude for Manufacturing plugin reads these inputs:

- The production plan, as a CSV or XLSX planning export to the M365 folder.
- Actual output, good and scrap, as a CSV or XLSX export from the MES (manufacturing execution system) to that folder.
- Downtime events with reason codes, as a CSV export from the MES or historian.
- New diagnoses from the `breakdown-diagnosis` skill.
- Stored day history from `morning-plant-pulse`, only inside Chain 3, the plugin's overnight run.

Thresholds for OEE (overall equipment effectiveness) are optional. If the plant profile has no `OEE thresholds` line, defaults apply and are labelled not confirmed.